The `user.interrupt` event is how a client breaks off an outcome in Claude Managed Agents (beta), where an outcome is a target result evaluated by a grader against a rubric. It has two effects. Work on the current outcome is paused, and the `result` field (C# and Go: `Result`) of the `span.outcome_evaluation_end` event is marked `interrupted`. The client can then start a different outcome in the session by sending a new `user.define_outcome` event.